A customer of a help desk assistant writes in: the finance manager who authorized the app to charge their Claude organization is leaving on Friday. Will the assistant stop working, and does someone need to approve it again? The developer was about to build a re-approval reminder for staff departures.

That reminder isn't needed. In Linked billing, a beta feature of Claude Platform OAuth, linking creates a connection between the customer's Claude organization and their user profile, the record in the developer's organization that stands for that customer. The owner of the connection is the customer's organization, not the individual who approved the app. When the finance manager leaves, the connection stays in place.